**`handleUrlValidation`**

`handleUrlValidation` answers Zoom's `endpoint.url_validation` webhook event in the Team Chat chatbot example of the Zoom plugin (anthropics/knowledge-work-plugins). It reads `plainToken` from `req.body.payload` and computes `encryptedToken`, a hex-encoded HMAC-SHA256 of that token keyed with the `ZOOM_VERIFICATION_TOKEN` environment variable. Both values go back as JSON with HTTP 200.

```javascript
function handleUrlValidation(req, res) {
  const { plainToken } = req.body.payload;

  const encryptedToken = crypto
    .createHmac('sha256', process.env.ZOOM_VERIFICATION_TOKEN)
    .update(plainToken)
    .digest('hex');

  return res.status(200).json({
    plainToken,
    encryptedToken
  });
}
```